After her architecture firm connected its company login system, office IT lead Sofia wants to know which access groups in the Anthropic organization came from that system and which someone made by hand.

The answer is in `source_type`, a String on each entry returned by the `anthropic_beta_rbac_groups` data source of the Anthropic Terraform provider (public beta). That data source reads RBAC (role-based access control) Groups into its `items` list, and `source_type` states how each group was created. It has two available values:

- `"direct"` marks groups created directly, for example in the organization's admin settings.
- `"scim"` marks groups provisioned by the identity provider.

Sofia can sort the entries on this attribute: the `"scim"` ones came from her identity provider, and the `"direct"` ones were created directly. The attribute is read-only.